**Q: Where in settings.json do I control whether Claude Code's desktop notifications show conversation text?**

It isn't a settings.json key. The setting is `showNotificationPreviews`, which chooses whether desktop notifications preview the conversation, and it is one of a short group of global config keys that Claude Code keeps in `~/.claude.json`.

The path is easy to mix up with the user settings file, `~/.claude/settings.json`, but they are two different files. `showNotificationPreviews` goes in `~/.claude.json`, not in the user file, the project's `.claude/settings.json`, `.claude/settings.local.json`, or managed settings.